Auditing whether an M&A data room is ready, keeping track of buyer Q&A, searching documents, inviting users and setting up folder structures can each be requested from Claude in natural language. M&A refers to mergers and acquisitions, and Q&A to questions and answers. These tasks become available through the Datasite plugin in the Claude marketplace, which links Claude to the user's Datasite virtual data room.